**Block order in a message with late results**

A late result is a `tool_result` block that delivers output for an async tool call already answered as `running`. In the Claude API `user` message that carries it, every `tool_result` block is placed ahead of any text, the same order that applies to all `user` messages. The results themselves have no required sequence, so a wait call's answer and late results for different calls can be arranged in whatever order suits the application.